**No usage prompt appears during EFS setup**

A company finishing Enterprise Frontier Safeguards setup might wait for the Verification Portal to ask whether its organization serves internal users or customers. That question doesn't come up in setup on two platforms: Claude Models on Google Cloud (Anthropic managed) and Claude Platform on AWS. For the beta program there, the choice between internal use and customer use is made on request by the company's Anthropic account team or by Anthropic support.